**The reminder project in "Building with the Claude API"**

The reminder project in Claude Academy's "Building with the Claude API" course is a tool use exercise that teaches Claude to set reminders for future dates. It relies on custom tools, which are capabilities the developer builds and makes available to Claude. The target interaction is short. A user writes, "Set a reminder for my doctor's appointment. It's a week from Thursday," and Claude responds, "OK, I will remind you." Reaching that result requires addressing several limitations in how Claude handles time and reminders.